# Help desk triage: four tickets about Claude Enterprise MCP tunnel connect tokens

A connect token is the credential read by the tunnel client in an install of the tunnel stack. These tickets all arrived under the label "rotate the token," and each one needs a different reply.

**Ticket 1: "The token was pasted into a shared chat. Can we do the normal replacement?"**
No. A leaked token calls for the response to a leaked credential in place of the routine replacement. The answer is the same when the tunnel is a research preview tunnel.

**Ticket 2: "Our tunnel's page in claude.ai has no Connect tokens section."**
That absence identifies a research preview tunnel, as does a **Beta** badge or the label **Beta token**. The requester should read about upgrading from research preview before replacing anything.

**Ticket 3: "We deploy with `kubectl apply`, and we can't find steps for it."**
Installs managed with `kubectl apply`, Kustomize included, and installs managed with Argo CD use the Helm instructions at every point where their tool has no instructions of its own.

**Ticket 4: "The new token exists. Should the Owner revoke the old one today to keep things tidy?"**
Only if every install has already moved to the new token. Revocation disconnects any install that still depends on the revoked token, so the work runs in a fixed order: create the new token, switch each install to it, and have an Owner revoke the old token last.

When a ticket fits more than one case, such as a leak on a tunnel that shows a **Beta** badge, the leaked-credential response still applies.